`context.notify()` is the `ListenerContext` method for sending notifications in Anthropic's Email Agent Demo. A listener, which is a TypeScript file that handles email events, calls it with a message and an options object containing `priority`. The priority takes one of three values: `"high"`, `"normal"` or `"low"`.

```typescript
await context.notify(`Urgent email: ${email.subject}`, {
  priority: "high"
});
```